**Q: I assumed the beta Claude API returns connector requests oldest first, like a queue. Is that how it works?**

No, the order is the opposite. List Connector Requests in the beta Claude API returns the organization's Connector Requests with the most recently requested first. A Connector Request is the organization's request for one directory connector, which members ask for and may be waiting on.

```
GET /v1/organizations/connector_requests
GET /v1/organizations/connector_requests/{directory_connector_id}
```

The first path is the list. The second path is Get Connector Request, which retrieves the organization's Connector Request for one directory connector. That request is addressed by the directory connector's ID, which goes in the `{directory_connector_id}` part of the path.